The operations director of a Medicaid health plan is scanning AI tools and asks two things of each one: was it designed for an organization like his, and what does it claim to improve?

For the Prior Authorization Review Skill, part of Anthropic's Claude for Healthcare plugin, the README answers both. Its target users are health insurance payer organizations, listed as Medicare Advantage, Commercial, and Medicaid MCOs (managed care organizations), which includes his plan. The README states three benefits as its value proposition: consistent, auditable decision-making; structured documentation for review processes; and freeing clinical reviewers to focus on complex cases. These are the skill's own stated aims. The director should also know that its coverage policies come from Medicare, and the README warns that payer-specific policies for commercial or Medicare Advantage plans may differ and are not applied.